Every Monday, a craft brewery's ordering bot counts hops and malt through one tool, checks the brewing calendar through another, and drafts purchase orders. The developer makes it write "notes to self" into a text file, because follow-up questions such as "why so much malt?" otherwise start from nothing.

Thinking on the Claude API fits this job. Thinking lets Claude reason through a problem before it answers, and an agent, such as a small inventory agent, can use it to reason between tool calls and keep that reasoning from one turn to the next. The developer configures the `thinking` field and sends the thinking blocks from responses back to the API.

Which earlier blocks are kept depends on the Claude model. A block that stays in the context is billed as input at the length of the full thinking. Each request of the tool loop has its own `max_tokens` limit.